**Wasted spend in Adspirer Marketing Analytics & Attribution: what does it catch?**

The wasted-spend and anomaly analysis in Adspirer Marketing Analytics & Attribution, a Claude marketplace plugin, does three things. First, it surfaces keywords, ad sets, ASINs (Amazon product identifiers) and placements that are spending money without converting. Second, it flags sudden shifts in cost-per-click or in conversion rate. Third, it compares performance with prior periods. The whole analysis is read-only, so a keyword that spends without converting gets surfaced for you to see, but the plugin itself does not pause or modify it.